**Q: I'd like MCP tools off by default and switched on one by one. Which keys can an `mcp_toolset` config entry hold in Claude Managed Agents?**

Disable everything in `default_config`, then enable the tools that you want in `configs`. The tool name below is a placeholder:

```json
{
  "type": "mcp_toolset",
  "mcp_server_name": "linear",
  "default_config": { "enabled": false },
  "configs": [{ "name": "TOOL_NAME", "enabled": true }]
}
```

An entry in an MCP `configs` list accepts exactly three keys: `name`, `enabled` and `permission_policy`. The `name` is the bare tool name, as the MCP server reports it. Leave out `type`, which these entries don't have. The web settings that `web_search` and `web_fetch` take in the agent toolset, such as `allowed_domains`, aren't accepted here either.